After Claude Code edits a file, Wei switches to another terminal and runs the code formatter. Before each commit he tries to remember the linter too, and about once a week he forgets and a style error slips into the repository.

Hooks take those steps off his list. In Claude Code, hooks run shell commands before or after the actions that Claude Code performs. Wei's two habits map onto them directly. One hook runs his formatter after every file edit, so the code is auto-formatted each time Claude Code changes it. Another hook runs lint before a commit. Because the commands are attached to Claude Code's actions, they no longer depend on Wei remembering to type them.